`client.Beta.Organization.ClaudeCode.ManagedSettings.RBACGroups.Delete` is a beta method in the Anthropic Go SDK that deletes the Claude Code managed settings of one RBAC (role-based access control) group. Its arguments are a context, the group ID, and a params struct named `body`. The call maps to DELETE /v1/organizations/claude_code/managed_settings/rbac_groups/{rbac_group_id}, and the result is a `*anthropic.BetaDeletedClaudeCodeRBACGroupManagedSettings` plus an error.

```go
client.Beta.Organization.ClaudeCode.ManagedSettings.RBACGroups.Delete(
	ctx context.Context,
	rbacGroupID string,
	body anthropic.BetaOrganizationClaudeCodeManagedSettingRBACGroupDeleteParams,
) (*anthropic.BetaDeletedClaudeCodeRBACGroupManagedSettings, error)
```